When Claude Tag, Claude working in a team's Slack, ignores group DMs in one paired workspace, check whether that workspace still sits on Legacy, the earlier Claude in Slack. A workspace left on that version gets no group DM answers from Claude Tag, although direct messages between one person and Claude are not affected. The older bot has also stopped answering in the channels of paired workspaces. Admins have no way to move the organization-wide Slack page, a workspace or a channel back to Legacy.